**Rates and vol quant here. The pyvar-derivatives skill goes beyond vanilla Black-Scholes into rough vol and fixed income, correct?**

Correct, going by its listing in the Claude marketplace. The `pyvar-derivatives` skill, which is part of the Pyvar Derivatives plugin, is described as covering Black-Scholes and tree options along with Heston, SABR, Dupire and rough-vol (rough volatility) models. The description also names exotic Monte Carlo options. For fixed income, it lists bonds and duration as well as yield curve functions. All of these belong to pyvar's set of 62 derivatives-pricing functions, which the listing says the skill runs on the live pyvar.com API.